**The `spinnerTipsOverride` setting in Claude Code**

`spinnerTipsOverride` is a setting for customizing spinner tips, added in Claude Code 2.1.45 on February 17, 2026. Its `tips` key takes an array of custom tip strings. The `excludeDefault` key is optional, and setting it to `true` shows only the custom tips instead of the built-in ones.

```json
{
  "spinnerTipsOverride": {
    "tips": ["Run the tests before pushing", "Keep commits small"],
    "excludeDefault": true
  }
}
```